An agent deployed through the Anthropic Terraform provider can be allowed to continue working and answer messages while tool calls are still running, in every session its deployment creates. New deployments start with this set to `disabled`. Choosing `enabled` returns a 400 when any model available to the agent lacks support for async tools. Deleting the setting from the configuration does not switch the behavior off, because the current value is kept; it has to be set to `disabled` explicitly. The setting is `async_tools` on `anthropic_beta_deployment`.